A lab manager has budget for one machine and has been asked whether it will handle a first attempt at designing small binding proteins from scratch. He needs a specification to compare against quotes.

The Binder Gauntlet guide in Anthropic's `anthropics/life-sciences` repository sets out the compute for a first run of its `binder-gauntlet` skill. The machine must be able to run Claude Code. It needs one modern data-centre GPU with at least 40 GB of memory, about 8 to 24 CPU cores, and 100 GB of disk, which holds model weights and intermediate files.

If the lab's existing card has less memory than that, it is not ruled out. According to the guide, smaller cards work with smaller batches, but the run takes longer.